Choosing the longer cache duration adds $3 per million tokens written on `claude-opus-5-6`: a 1h cache write is $8 / MTok, against $5 / MTok for a 5m cache write (MTok means one million tokens). Reads are far cheaper at $0.20 / MTok, which equals 5% of base input. These three figures make up prompt caching pricing for Claude Opus 5.6. The read rate varies by model, so it shouldn't be assumed for other Claude models.